**Decision guide: thin evidence in a breakdown diagnosis**

The breakdown-diagnosis skill in Anthropic's Claude for Manufacturing plugin draws on sensor data, maintenance history, photos and the manufacturer's manual. When one of these is weak or missing, the skill prescribes what Claude does.

| Situation | What the skill tells Claude to do |
|---|---|
| The asset has no sensor data | Proceed on history, notes, photos and the manual, and say clearly that sensor evidence was unavailable. The skill calls this the normal run, not a degraded one, since it says most assets are not instrumented. |
| A sensor export exists but misses the failure window | Say so, and do not reason from adjacent data. |
| The asset is new and has no history | Fall back to the manual and to sibling assets of the same model, and state which was used. |
| Close-out notes read "fixed," "repaired" or "OK now" | Report the coverage honestly rather than over-reading them. |
| Photos are ambiguous | Describe what is visible and name what cannot be told apart from the image. |
| Two candidate causes are equally supported | Present both without breaking the tie artificially. |

Several of these responses involve a count or an absence, which brings in the figures block, a part of the output that lists each such claim with the query behind it. The block is required whenever the output states a count, a duration, a ratio or an absence. A statement of the form "N of M notes were usable" belongs there, as does "no history found," and the prose quotes the block. When a document search turns up nothing, the wording is "not found by search" and never "does not exist."